# Case study: two offices, two languages, two different refusals

Camille and Kenji work for separate organizations, and each uses claude.ai in a language other than English. Both are refused when saving an attestation, a value on a control on the Security posture page. Their on-screen text does not match the English quotations, which is expected, since wording and language can differ. When and where the message appears still identifies it.

**Camille** saw nothing unusual until she clicked **Attest**. That sequence points to "This control's attestation has a comment that this page no longer shows for your organization." Her first step is to contact the Anthropic account team and leave the attestation uncleared. A reload would not end this refusal. Passing the task to her Owner is no remedy, as the refusal can apply to everyone who can attest.

**Kenji** found a notice on the attestation itself and again in the dialog box, where **Attest** could not be clicked. That pattern means "This attestation may have a comment that couldn't be loaded." He reloads and tries again, and he contacts the account team if the notice persists. At neither point does he clear: doing so would irreversibly delete any comment and might leave the notice everywhere. He is an Owner and recalls no comment on this control, yet neither detail matters, because the notice appears on every attestation and regardless of role.

Vocabulary also shifts in English. For an accepted risk on an automatic or information-only control, the messages say "accepted risk" and "reason" instead of "attestation" and "comment." The sentence normally added to the clear confirmation after a loading failure, "Clearing also deletes any comment that couldn't be loaded," says "reason" there too.